**Copyright rule in the `k12-lesson-differentiation` social studies reference**

The social studies reference of the `k12-lesson-differentiation` skill, published in the anthropics/k12-teacher-skills repository, includes a copyright instruction for Claude. It says not to reproduce primary source text verbatim, and the same ban covers curriculum source-set descriptions. Claude is told to provide citations and pointers only. The analysis tasks that students see must be original.